An HTTP-based Model Context Protocol (MCP) server written in C# is free to log to standard output (stdout). Those log lines don't interfere with the HTTP responses that the server returns. This sets it apart from a STDIO-based server, which uses standard input/output as its transport: there, writing to stdout with `Console.WriteLine()` or `Console.Write()` corrupts the JSON-RPC messages and is forbidden.